**Checking that an MCP App renders and its tool calls work**

Verifying an MCP App, the interactive UI of a Model Context Protocol server, involves triggering its tool, watching the interface appear, and using it. A development host can do this: after you pick a tool and invoke it, the UI resource is retrieved and displayed inside a sandboxed iframe, ready for interaction and for confirming that tool calls behave correctly. The test host that offers this workflow is basic-host, included in the `ext-apps` repository.